# Decision guide: how to avoid repeating context to Claude

Supplying the same information again and again uses up a Claude plan's usage limits. The right alternative in the Claude apps depends on where the information is and which plan you have.

**The information is earlier in the current chat.** Refer back to it. Claude remembers context within a single conversation, and this holds for all users. Writing "As mentioned earlier" builds on what was already said without restating it.

**The information is in a previous conversation.** On a paid plan (Pro, Max, Ultra, Team or Enterprise), prompt Claude to search your past chats and reference what is relevant in the new one. This chat search saves you from providing the same details a second time.

**The context should accumulate over many conversations.** Claude's memory and project summaries build context across conversations. They are available on the same paid plans: Pro, Max, Ultra, Team and Enterprise.

**The information is a set of documents you will ask about many times.** Add the documents to a project. Someone writing a research paper, for instance, can put all the reference materials in a project and ask multiple questions about them while using fewer messages than uploading the files each time would take. The saving comes from caching, which expires after a period of inactivity, so the first message after a long break counts that content in full.

**The project needs to hold more knowledge.** Projects offer a Retrieval Augmented Generation (RAG) mode, which allows for expanded project knowledge capacity.